**Four mistakes that prolong a model gateway outage**

These errors come up when a self-hosted Claude Managed Agents server reaches its model through a model gateway and an operator tries to work around streaming trouble.

**1. Letting a buffering gateway run while you investigate.** Buffering means that the gateway holds a streamed reply back. When the hold outlasts `limits.stream_idle_timeout`, which defaults to 5 minutes, the server retries and keeps doing so until the turn fails. Each attempt might be billed, so the problem can cost money on top of the lost turn.

**2. Switching providers with leftover settings.** Streaming can be turned off only on the `gateway` provider, and that provider doesn't accept every setting that others do. `inference.model_fallback` is one example. If such a setting is still present at the switch, the server won't start. Delete the unaccepted settings first and change the provider second.

**3. Raising only the gateway's read timeout.** Non-streamed replies need longer read timeouts on the gateway and also on its proxies. The value to match on all of them is `limits.model_call_timeout`, 20 minutes by default.

**4. Flipping the streaming setting first.** Setting `inference.gateway.streaming` to `false` and applying the change is the final step. Before it, the read timeouts should already match `limits.model_call_timeout`, and the server should already be on the `gateway` provider.